# Anatomy of the `/competitive-analysis` Command File

Anthropic's GitHub repository anthropics/claude-agent-sdk-demos includes a demo called research-agent, a multi-agent system in which specialized subagents research a topic and produce a report. Among its slash commands is `/competitive-analysis <company>`, which carries out a comprehensive competitive analysis of a company or a product. The command is defined in one Markdown file, `research-agent/.claude/commands/competitive-analysis.md`.

That file opens with frontmatter, a block of metadata between two `---` lines, followed by the first line of the prompt:

```markdown
---
description: Perform competitive analysis on companies or products
argument-hint: "<company or product name>"
---

Perform a comprehensive competitive analysis on: $ARGUMENTS
```

The `description` field states the command's purpose, and `argument-hint` shows the kind of input it expects: the name of a company or of a product. In the prompt body, the placeholder `$ARGUMENTS` stands for the input the user supplies.

Below the opening line comes a heading, "Analysis Framework", which divides the work into five numbered parts:

1. Company/Product Overview
2. Product/Service Analysis
3. Market Position
4. Recent Developments
5. Strategic Direction

Two further headings, "Research Approach" and "Output Format", follow the framework. The file ends with an instruction about storage: the agent is to save the report in `files/reports/` under a clear name. As an example of such a name, the prompt offers the pattern `competitive_analysis_[company]_[date].txt`, in which the bracketed words mark where the company and the date go.